HTTP 429 from the Claude Messages API doesn't identify a single cause. Reaching the monthly spend cap returns a 429 too, carrying the error code `enforced_spend_limit_reached`. With the general 429 branch on top, the spend-cap branch below it never gets that error. The fix, valid for every error code, is narrow before broad. In the latest Python SDK, that puts `anthropic.EnforcedSpendLimitReachedError` above `anthropic.RateLimitError`.

```python
client = anthropic.Anthropic()

try:
    client.messages.create(
        model="claude-opus-5-6",
        max_tokens=1024,
        messages=[{"role": "user", "content": "List two primes."}],
    )
except anthropic.EnforcedSpendLimitReachedError:  # narrow
    print("spend cap reached")
except anthropic.RateLimitError:  # broad
    print("rate limited")
```